Skills are folders of instructions, scripts and resources. Claude loads them dynamically to improve its performance on specialized tasks. In a Claude Enterprise deployment, Skills are among the key enterprise features that admins should make sure users understand, along with Projects, Artifacts and Enterprise Search. The three kinds of content a Skill folder holds are instructions, scripts and resources.